**List chats (Compliance API)**

List chats is an endpoint in Anthropic's Compliance API:

```
GET /v1/compliance/apps/chats
```

It returns chat metadata and supports filtering for targeted compliance review. Results come back in chronological order, time ascending, according to the `order_by` key. When two chats have the same value for that key, the tie is broken by id.